Model Context Protocol (MCP) authorization is built on OAuth 2.1. SEP-2207, a Final MCP proposal created on 2026-02-04, observed that many real-world deployments nevertheless rely on Authorization Servers that implement OpenID Connect (OIDC) as well. The proposal named the handling of refresh tokens as a key difference between pure OAuth and OIDC, and its guidance addresses that difference. It stands as a record of the accepted design, with the current MCP specification as the authority on requirements.